`client.skills` is the Skills resource of the Anthropic Python SDK, with four methods of its own. `create(**params)` sends POST `/v1/skills` and returns a `Skill`. `retrieve(skill_id)` sends GET `/v1/skills/{skill_id}` and also returns a `Skill`. `list(**params)` sends GET `/v1/skills` and returns `SyncPageCursor[Skill]`. `delete(skill_id)` sends DELETE `/v1/skills/{skill_id}` and returns a `DeletedSkill`.

```python
skill = client.skills.create(**params)    # Skill
skill = client.skills.retrieve(skill_id)  # Skill
page = client.skills.list(**params)       # SyncPageCursor[Skill]
deleted = client.skills.delete(skill_id)  # DeletedSkill
```